Handing over a Slack configuration scanner to a new teammate, an engineer at an agricultural equipment dealer wants the README to say what the scan of Claude's settings can miss.

The scanner runs on the Claude Tag API, a beta for Claude Enterprise organizations only. An audit through it has five gaps:

1. Targets of a Bundle (a named set of access, such as connectors and repositories) show only channels and workspaces. Other attachments are checked in claude.ai.
2. Bundles that Claude Tag manages aren't listed.
3. Channels that aren't set up aren't listed. They follow their workspace.
4. Enterprise Grid workspaces that aren't set up aren't listed. They are checked in claude.ai.
5. Channels shared across Grid workspaces can differ from the response. Claude might use only the organization's Slack defaults, it can be on through another workspace, and sharing changes which Bundles apply.